**Q: Redeploying the Claude Desktop `.pkg` stopped the admin-password update prompt on our personal Macs, so it should do the same on a shared Mac, right? We're on Claude for Government.**

No. On a Mac that several people use, the `.pkg` doesn't stop the administrator-credentials prompt for everyone. Turn automatic updates off instead:

1. Add `disableAutoUpdates` to the Mac's configuration profile.
2. Have a Claude for Government tenant administrator turn on and lock **Block automatic updates** for a directory group that includes those people. Before choosing the group, check what happens when someone belongs to more than one group.

```xml
<key>disableAutoUpdates</key>
<string>true</string>
```

Your agency must then deploy each new version itself, to every Mac and Windows computer that the group's members use.